**The open tool round**

An open tool round is the state of a Claude API conversation in which an assistant turn contains a `tool_use` block and the matching `tool_result` has not yet been sent. On models with preserved thinking, including Claude Fable 5.1 and Claude Sonnet 5.5, compaction must never happen in this state. The assistant turn that is waiting goes back to the API with its thinking intact, and compaction waits until the round has finished.